**Support ticket: "Batch was supposed to give me 300k output tokens on Claude Haiku 4.5"**

*Customer report.* A nightly job generates long product catalogs with Claude Haiku 4.5. The customer moved it to the Message Batches API, expecting both a lower bill and 300k-token outputs.

*Finding.* Only the first expectation holds. Batch requests to Claude Haiku 4.5 are discounted 50% on input and on output. The longer output is a separate beta feature, switched on with the `output-300k-2026-03-24` header, and Claude Haiku 4.5 is not on its list of models.

*Which models are eligible.* With that beta header, on the Message Batches API, these nine support up to 300k output tokens:

- Haiku: Claude Haiku 5.5
- Sonnet: Claude Sonnet 4.6, Sonnet 5, Sonnet 5.5
- Opus: Claude Opus 4.6, Opus 4.7, Opus 4.8, Opus 5, Opus 5.5

*Customer's follow-up: "Would Claude Fable 5.2 do it?"* That model is not listed for the header either. Its max output on the synchronous Messages API is 128K tokens. It costs $8 input and $40 output per million tokens, offers a 1M context window, always uses adaptive thinking (the model decides how much to think) with a default effort of `high` on the Claude API, and has a Jun 2026 reliable knowledge cutoff.

*Resolution.* The customer can pick an eligible model or split each catalog into smaller requests. The stated output limit for Claude Haiku 4.5 is 64K tokens on the synchronous Messages API. The job can keep sending product photos, because Claude Haiku 4.5 accepts images alongside text, though it returns only text. The Models API lets the job query limits and capabilities programmatically.